# Annotated conversation: one data import, four attempted results

This trace follows a custom tool, `import_rows`, through a Claude Messages API conversation with async tools. The request defines the tool, lists the wait tool in `tools`, and uses a model that supports async tools.

**Step 1. Claude calls `import_rows`.** The application answers with `status: "running"`. That field is what makes the call async. A block that read "Import started" but had no `status` would have been the call's final result, with no room for more. Any call that needs several results has to be answered with a running result first.

**Step 2. A status event arrives before the request goes out.** Appending it would place two results for the call together with no Claude response between them, which returns `each tool_use must have a single result`. The older one is the first running result, so the newer one decides the fix:

- The newer one is also running: take it out and deliver its output after Claude's next response.
- The newer one is final: send it alone in place of both.

**Step 3. After Claude responds, events for 40% and 70% pile up.** Each is a progress update, a later result that is still running. Sent back to back, they return the same error. The application writes a single block with both outputs and the `status` of the newer event.

**Step 4. The final result goes out, and then a stray event follows.** The call is closed, so the event is dropped. The error for sending it depends on the history:

| History | Error |
|---|---|
| No Claude response after the final result | `each tool_use must have a single result` |
| Running result, then final result | `was sent after the call ended` |
| First result was final | ``unexpected `tool_use_id` found in `tool_result` blocks`` |